A security engineer at a large company supports developers who use Claude Code all day. She wants to know when configuration is altered while a session is still running, and in some cases she wants to stop the alteration.

Claude Code 2.1.49 added a hook event for this, named `ConfigChange`. A hook event is a moment at which Claude Code fires the hooks attached to it, and `ConfigChange` fires when configuration files change during a session. According to Anthropic's changelog, the event enables two things: enterprise security auditing and optional blocking of settings changes.

Blocking is optional, so she can use `ConfigChange` purely for auditing and let the changes go through. She can also use it to block settings changes that she doesn't want made mid-session.